Five campaign owners report to Elena, a VP of marketing at a home-security company, and five different recaps reach her desk. One defines conversion differently, another uses an old slide template, and comparing programs takes guesswork.

Sharing a customized skill in Claude Cowork fixes the inconsistency. The /performance-report skill comes with the Marketing plugin and builds marketing performance reports. Once someone on the team has customized it, the skill carries the team's KPI definitions, deck template, and artifact layout.

Elena has one campaign owner refine a recap in Cowork and then ask it to edit the /performance-report skill with that feedback. The owner shares the customized skill with teammates. Every campaign owner then reports the same way, and leadership reads one consistent recap no matter which program it came from.